**Permanence of deletion under custom data retention (Claude Enterprise)**

Custom data retention on a Claude Enterprise plan deletes data permanently. Once chat or project data is past its retention period, the length of time the organization has chosen for Claude to store it, the data cannot be recovered. This covers expired chats with their artifacts, and expired projects with the chats and artifacts inside them.